Identifying problems before they escalate, through analysis and recommendations, is what Anthropic's Grafana case study called a shift from reactive to proactive observability for customers. Executives gain direct access too. "CTOs and CEOs can query their data like a seasoned SRE," observed Maurice Rochau of Grafana Labs, using the abbreviation for Site Reliability Engineer. Both statements concern Grafana Assistant, the company's Claude-powered multi-agent assistant.